**Arguments in pieces or in one delivery**

In one request, a flight search's `destination` shows up first and `departure_date` follows. In another, the complete set of arguments lands together as the call finishes. Both are expected when you stream a Claude API response that uses strict tool use (`strict: true`), so plan for both rather than picking one. You will not see the `tool_use` block begin until there is a first input ready to send.